**Multiple stop sequences**

The `stop_sequences` argument of the Python `chat` helper in the Claude with Amazon Bedrock course on Claude Academy accepts more than one string. A stop sequence is text that ends Claude's response once Claude generates it. When several are supplied, Claude stops at whichever one it encounters first.

```python
chat(messages, stop_sequences=["5", "3, 4"])
```

This call gives Claude on Amazon Bedrock two possible stopping points, `"5"` and `"3, 4"`, for the same list of messages.